A game studio's tools programmer, Sofia, has eight saved Claude Code prompts and expects the collection to grow. She is unsure whether to sort the files into folders now or leave them side by side.

The command-development skill in Anthropic's plugin-dev plugin decides this by count and category. For 5-15 slash commands with no clear categories, it recommends a flat structure, with every Markdown command file directly in `.claude/commands/`:

```
.claude/commands/
├── build.md
├── test.md
├── deploy.md
├── review.md
└── docs.md
```

For 15+ commands with clear categories, it recommends a namespaced structure of subdirectories, such as `ci/`, `git/` and `docs/`. Sofia's eight unrelated commands fit the flat layout. The skill also notes that `.claude/commands/` is a legacy format: new skills should use `.claude/skills/<name>/SKILL.md`, and both are loaded identically.